Which administrative tasks can be automated no matter what kind of Claude organization you run? Managing members and invites can, using the same endpoints. So can working with the IP allowlist (in beta) and pulling reports from the Usage and Cost Analytics API. Beyond those, Claude Console (Claude Platform) and Claude Enterprise (claude.ai) get different subsets of the one Admin API they share, and their Admin API keys differ as well.